Every Monday, reports that nobody remembers requesting land in a logistics team's Claude accounts. Farida, the company's admin, wants these recurring cloud jobs stopped across the organization, and she has been messaging people one by one to ask them to cancel theirs.

Her company is on an Enterprise plan and uses the new unified Claude experience, which combines chat and Cowork in one conversation and appears in admin settings as Chat and Cowork unified. One control covers her goal: the Scheduled tasks setting in Organization settings.

Turning it off has two effects. Scheduled tasks that execute remotely are disabled for the whole organization, and users can no longer create new scheduled tasks in the cloud. Farida should tell the teams about the second effect first, because anyone planning a new cloud task will be blocked as well.